**Q: I'm a teacher who's fairly new to Claude. Is there anything I can add to it that brings in Oak's teaching materials, and would I have to pay for the resources?**

Yes, there is an Oak National Academy plugin. It is listed among the plugins in the Claude marketplace on claude.com, and its listing has an "Add to Claude" button. The listing describes what the plugin offers as "Free, national curriculum-aligned Oak teaching resources." By that description, the Oak resources cost nothing, and they are aligned to the national curriculum. The plugin's components cover tasks such as checking the sequence of a draft plan, finding documented pupil misconceptions for a topic, applying Oak's curriculum principles and checking accessibility.